Claude Fable 5.2 came out on November 9, 2026, as a model for demanding reasoning and long-horizon agentic work, meaning tasks that an agent pursues over a long stretch. Typical uses include agent sessions lasting hours, deep research that proceeds through many steps, and analysis carried all the way to a finished document, spreadsheet, or deck. Its status is Active (latest), and its retirement date is not sooner than November 9, 2027.